**`prefix_mismatch_behavior`: value and result**

`prefix_mismatch_behavior` selects the response to a replayed `thinking` block whose preceding conversation has been edited. The results were observed on Claude Opus 5.5 on 2026-09-23 and on Claude Sonnet 5.5 on 2026-09-29, and they matched:

| Setting | Result for an edited history |
|---|---|
| `"error"` | 400 |
| `"drop_block"` | block dropped, reason `prefix_binding_mismatch` |
| unset | `thinking_mismatch_allowed` entry |

One exception applies on Claude Sonnet 5.5: with the thinking type `"between_tools"`, `drop_block` cannot be used.